A principal at a public middle school in Ohio hears two teachers talking about using Claude to plan lessons. His supply budget for the year is already spent, so he assumes he will have to turn down any request to pay for it.

He has nothing to pay for. Claude for Teachers is available now at no cost to verified US K-12 educators. The free offer has two conditions: the person must be a K-12 educator in the United States, and that status must be verified. His teachers work at a US middle school, so once verified they can use Claude for Teachers free of charge. They can then have it plan differentiated lessons from class data such as rosters, scores and attendance, and have it coach their teaching from each day's lesson.